**Where, what and why: the user's view of a completed fix**

A user who asked for help with a syntax error in `primes.py` gets three answers at the end of the example conversation with `claude-opus-5-6`. Where: line 19, in `get_primes`. What: `for num in range(2, limit + 1)` became `for num in range(2, limit + 1):`. Why: without the colon, Python doesn't know where the code block begins, so it raises a syntax error. This summary is Claude's final message, sent after a successful `str_replace` with the Claude API text editor tool.